**Q: My understanding is that the Zoom plugin's "Virtual Agent Campaign Web and Mobile Wrapper" flow is for teams that plan to rebuild their bot interface natively on Android and iOS. Is that right?**

No, it points the other way. One of the three situations that the partner-built Zoom plugin for Claude names for this flow is wanting to avoid rebuilding the bot UI natively on each platform. A second is already running a campaign-based web embed and needing mobile behavior to be consistent with it. The third is needing native app callbacks for exit or support handoff while keeping the web bot logic. For a Zoom Virtual Agent team, then, the bot logic stays on the web side and the native app receives callbacks.